**Worked Example: A Proposed AI Use Case in AI Governance Legal**

Suppose a lawyer uses AI Governance Legal, a Claude marketplace plugin, and a colleague proposes adopting a vendor's AI tool. The plugin's listed functions cover this situation from several sides.

Beforehand, the lawyer ran the cold-start-interview skill. It learned the lawyer's AI governance practice and, drawing on materials that included the AI policy and a reference impact assessment, wrote `~/.claude/plugins/config/claude-for-legal/ai-governance-legal/CLAUDE.md`.

With the proposal in hand, the lawyer can have the plugin triage the use case against the registry. Because a vendor is involved, the plugin can also review the vendor's AI terms, looking for training-on-data and liability gaps.

For an AI impact assessment (AIA), the lawyer turns to the aia-generation skill. The assessment combines structured intake, risk analysis and a regulatory classification for each regime in scope. It also includes a policy consistency diff, and it delivers a recommendation with conditions.

The plugin's fourth listed function is keeping the AI policy current with practice, and the policy-monitor skill handles it in two ways. The lawyer can put a direct query to it about a proposed new AI practice, such as this one. Separately, its weekly sweep goes through saved AIAs, triage results and vendor reviews to find policy drift. Those three inputs are the same kinds of work that this proposal produced: a triage result, a vendor review and an impact assessment.